**Q: Deploys have stopped across the whole fleet, yet the deploy system reports healthy. Where do I look, and who gets it?**

See whether an org-wide policy or admission change landed in the same window. The On-Call Kit's deploy-rollout triage reference (a fictional worked example in anthropics/oncall-kit) says that this combination usually means an enforcement layer is rejecting what it used to accept, because enforcement fails closed. The next step is to read the admission log and find the named policy. Then route the incident to that policy's owner, and include the exact rejection line from the log.